# Worked example: `git` and `curl` fail in a local Code session on a Mac

An administrator runs Claude Desktop on 3P (third-party inference) behind a proxy that intercepts TLS. `NODE_EXTRA_CA_CERTS` is already set, and inference works. In a local Code session, however, `git` and `curl` commands fail certificate verification. On macOS those commands don't read `NODE_EXTRA_CA_CERTS`, so they need a separate PEM file.

**Build the file.** It starts with the contents of `/etc/ssl/cert.pem`, followed by each private CA certificate needed by `curl`, `git`, `pip` and Python's `requests` library. The file names here are the administrator's own:

```bash
cat /etc/ssl/cert.pem corp-root.pem registry-root.pem > tools-ca.pem
```

The private registry's CA is included because, once the variables are set, these tools use the new file instead of a CA file named in git's `http.sslCAInfo`, in pip's own settings, or on a `requests` session.

**Store it.** The file goes under `/Library/Application Support/ClaudeCode/`, readable by every user and changeable only by administrators.

**Point both variables at it** in the `env` block of Claude Code managed settings:

```json
{
  "env": {
    "NODE_EXTRA_CA_CERTS": "/Library/Application Support/ClaudeCode/corp-ca.pem",
    "CURL_CA_BUNDLE": "/Library/Application Support/ClaudeCode/tools-ca.pem",
    "GIT_SSL_CAINFO": "/Library/Application Support/ClaudeCode/tools-ca.pem"
  },
  "parentSettingsBehavior": "merge"
}
```

This device already had `parentSettingsBehavior`, so the key stays as it was. On a device getting its first managed settings the key must be added, because new settings can otherwise replace Claude Desktop's policy, sandbox included. The administrator then quits and reopens Claude Desktop.

A related case is a git plugin marketplace. There the app itself runs the device's `git` to clone, and that `git` reads the system-level git configuration, not the user's own.